The web page rules in the `RULES.md` of tinyshop, a sample shop service in Anthropic's claude-cookbooks repository, describe how the page responds to a person. A second click while the first is still on its way does nothing. A refused action shows why and leaves the page as it was. An amount a person types is read to the cent, or refused before anything is sent. Every control has a label that a screen reader reads out.